`str_replace_based_edit_tool`, the Claude API's text editor tool, calls for clearly specified file paths in the prompt when they are needed, especially if the task involves multiple files or files in different directories. "Review my helper file" is the less helpful form, since it gives no path. The better form states the directory and the file name: "Can you check my utils/helpers.py file for any performance issues?"